**Decision guide: what to check before changing a Claude agent to cut cost**

Use these conditions for an agent on the Claude API or Managed Agents.

**If the agent runs on Managed Agents and starts workflow runs,** read the workflow it wrote before touching the agent or your own code. In dynamic workflows, that agent-written workflow launches the run's agents, and they consume tokens. Expect a charge, because the read is a paid model call.

**If tasks take many turns,** count them and check whether large tool results accumulate from turn to turn.

**If requests omit both `thinking` and `effort`,** establish what your model does by default. A default that runs thinking adds output tokens that the visible answer does not show.

**If you plan to switch models while `effort` stays unset,** compare the defaults of both models first. They differ across Claude models, so the same request may land a level above or below where it ran before.

**If the model is a generation or two behind the current one in its tier,** add the upgrade to your list of cost levers. Check too whether anyone ever tested the model and effort choices across settings on an eval, the project's scored test set.

**If a decision depends on what a model or platform supports,** verify it at the time you decide. Defaults, acceptance of `effort`, the supported levels, and feature availability on Amazon Bedrock, Vertex AI and Microsoft Foundry vary between releases. Consult current Claude Platform documentation or the live Models API, and treat remembered values as unconfirmed.